Rust Analyzer LSP, the Claude Code plugin built on the official Rust language server, supports refactoring operations on Rust code. It also has rustfmt formatting integrated, and it offers code navigation for .rs files, which its listing in the Claude plugin marketplace describes as comprehensive.